**Mixing scopes from unrelated APIs on the same key: allowed?**

*New to Claude Enterprise admin work. The scopes are grouped by API, so I guessed each key has to stay inside one group.*

Yes, mixing is allowed. The grouping tells you which API a scope belongs to, and a single Enterprise Admin API key can hold scopes from several APIs at once. `read:analytics` (the analytics APIs) and `read:spend_limits` (the Spend Limits API) can sit on the same key, so one script can pull cost reports and check members' limits with one credential.

Who creates the key matters here. The primary owner can select any scope. An organization owner can select only Compliance API scopes, and only on a key for their own organization, so a key like this one has to come from the primary owner.